Kofi is assembling a launch kit and notices that his web listing and his social post disagree about what the product is made of. Both came from one run of the orchestrator-workers pattern, copied from the Claude Cookbook's Python tutorial (December 19, 2024), where an orchestrator LLM assigns subtasks and worker LLMs write them.

The tutorial's sample outputs had the same gap. The technical and practical versions described an 18/8 stainless steel bottle, while the lifestyle version said 100% recycled ocean-bound plastic. Each worker is prompted separately, and the implementation ends by returning the results side by side:

```python
return {
    "analysis": analysis,
    "worker_results": worker_results,
}
```

No synthesis step reconciles them. The tutorial lists a synthesis phase, in which an LLM combines worker outputs, as an enhancement to add. Until Kofi builds one, he has to compare the entries in `worker_results` himself.